The logo of a live Linked billing app (Claude Platform OAuth, beta) is managed on the app's **Appearance** tab in the Claude Console. Uploading a new image or removing the current one opens a dialog box. Click **Send to review** there to complete the change. If you cancel the dialog box, the app keeps the logo that it had.